**How `workspace_ids[]` decides coverage**

The `workspace_ids[]` filter of List Telemetry Destinations (`GET /v1/organizations/telemetry_destinations`, a beta Claude API endpoint) returns destinations that cover a requested workspace. Coverage has three forms. A destination covers the workspace when its `workspaces.type` is `all`, when its `include` list has the workspace, or when its `exclude` list doesn't have the workspace. A destination that covers at least one of the requested workspaces appears in the results.